**Saving commits before the runner deletes a workspace**

Unpushed work can be lost when a Claude Code self-hosted runner (public beta, Team and Enterprise plans) ends a session itself, as in a drain or idle release, and deletes the workspace. The runner can first send primary session branches that have new commits to `origin`. That attempt is best-effort, lengthens the shutdown budget by 30 seconds, and skips repositories from a `checkout` hook, which need a snapshot in the `post-session` hook. You need git 2.29 or later to resume from the branches, and push access should be limited to `claude/*` refs. The off-by-default switch is `--push-outcome-on-release`, or `SELF_HOSTED_RUNNER_PUSH_OUTCOME_ON_RELEASE`.